**We run a local LLM and also call hosted models. I heard the ngrok plugin for Claude can route prompts between them. True?**

That is what the ngrok plugin's listing in the Claude marketplace says. It names two requests that concern AI traffic. First, a user can ask Claude to "route AI prompts between local LLMs and frontier models," which fits a setup with a locally run large language model alongside frontier ones. Second, a user can ask Claude to fail over prompts between frontier and open weight models. Failover means sending prompts to an alternative model when the first one fails. The pairings differ: routing is described for local LLMs and frontier models, and failover for frontier and open weight models.